`showTurnDuration` decides whether Claude Code prints the turn duration message after each response, a line such as "Cooked for 1m 6s · done 6:05 PM". It is a Boolean that defaults to `true`, and `false` hides the message. Any settings file can hold it: user, project, local or managed. In `/config` the same setting is listed as **Show turn duration**. When no settings file sets the key, a value that an older version left in `~/.claude.json` applies.

```json
{
  "showTurnDuration": false
}
```